**`updatedInput` in a Claude Code PreToolUse hook script**

`updatedInput`, returned inside `hookSpecificOutput`, is how a Claude Code PreToolUse hook rewrites a Bash command before it runs. This Bash script, which needs `jq`, reads the hook input, extracts `.tool_input.command`, and checks it against a pattern for `npm test`, `pytest`, or `go test`. A match is rewritten to keep the last 100 lines of output. Any other command produces `{}`.

```bash
#!/bin/bash
input=$(cat)
cmd=$(echo "$input" | jq -r '.tool_input.command')

pattern='^(npm test|pytest|go test)( [^;&|<>`$#\\[:cntrl:]]*)?$'
if [[ "$cmd" =~ $pattern ]]; then
  filtered_cmd="$cmd 2>&1 | tail -n 100"
  echo "$input" | jq --arg filtered "$filtered_cmd" \
    '{hookSpecificOutput: {hookEventName: "PreToolUse", updatedInput: (.tool_input + {command: $filtered})}}'
else
  echo "{}"
fi
```